A quality manager at a castings buyer has traced a run of cracked housings to a vendor, probably, and purchasing wants to look at alternatives. She worries that shopping around will be read as a verdict against that vendor before the case is settled.

The `supplier-quote-request` skill in Anthropic's Claude for Manufacturing plugin, which builds request-for-quote (RFQ) packages for suppliers, starts from one of two triggers. One is a direct request to source a part. The other is an approved supplier-caused flag from Chain 5, a determination that a nonconformance came from a supplier. When a flag is the trigger, Claude carries its evidence forward into the sourcing work, including the `evidence_against` field and the competing candidates. The purpose is that nobody treats an exploratory search as a response to an established supplier failure.